A parking-meter payments company pastes a Claude credential into its build settings and wants to stop. Its CI provider signs a token (a JWT) describing each run, and the team wants only certain runs to act as its bot.

On Claude Platform, this is decided by a federation rule, part of Workload Identity Federation (WIF). A rule has an ID of the form `fdrl_...` and joins three things:

- `issuer_id` names the federation issuer (`fdis_...`), the OIDC identity provider registered with the organization.
- `target` names the service account (`svac_...`), the non-human identity to act as.
- `match` holds the conditions a JWT must satisfy, such as `subject_prefix` and `claims`.

When a JWT from that issuer satisfies `match`, it can mint a token acting as the target. The company creates the rule through the Claude Admin API using an `org:admin` OAuth token.